Incident threads that read like real on-call conversations, but whose people and events are invented, are included in Anthropic's On-Call Kit as test fixtures. One of them carries the date 2026-06-28, features the made-up participants Jordan Lee and Priya Shah, and bears the label "FICTIONAL — test fixture". That thread is `INC-2031.md`, stored under `test-fixtures/corpus/threads/` in the GitHub repository anthropics/oncall-kit.